**Getting git working for Claude Code on a Mac**

A Claude Code step that needs git can't proceed on a Mac where the developer tools providing git are absent, and it reports `git is not installed on this Mac`. Recovery takes three steps: start the installation from Terminal, see it through to the end, and then repeat the action in Claude Code. The Terminal command that begins the installation is `xcode-select --install`.